**Did the newer Claude Sonnet 3.5 version outlive the older one?**

*`claude-3-5-sonnet-20240620` is dead, I know. Would switching to `claude-3-5-sonnet-20241022` get my Claude API calls working again?*

It wouldn't. The two Claude Sonnet 3.5 models shared one schedule: Anthropic deprecated both on August 13, 2025 and retired both on October 28, 2025. The later date in the second ID bought it no extra time, so requests to `claude-3-5-sonnet-20241022` fail just as requests to `claude-3-5-sonnet-20240620` do.

They also share a recommended replacement, `claude-sonnet-5-5` (Claude Sonnet 5.5). Whichever Claude Sonnet 3.5 ID appears in your code, that is the model to move to.